**Q: The MegaScenes Video Generator plugin is marked "Verified" in the Claude marketplace. That's about Anthropic confirming who the developer is, correct?**

Correct. Verified is the developer tier shown for Video Generator, the MegaScenes plugin that turns ordered text cards into an MP4. The marketplace explains the tier in one sentence: "Verified plugins come from developers whose identity Anthropic has verified." For this plugin the developer is MegaScenes, so the label means that Anthropic has verified MegaScenes' identity. As worded, the definition concerns who the developer is. The description of what the plugin does, such as animated titles, accent shapes and transitions, comes from MegaScenes.